**The Subscription tag in the Zoom Commerce API**

The partner-built Zoom plugin in the GitHub repository anthropics/knowledge-work-plugins is a Claude plugin for planning, building and debugging Zoom integrations. Its rest-api skill includes a reference file, `commerce.md`, which describes itself as an endpoint inventory mirroring the official Zoom API Hub OpenAPI document for the Commerce product area. The inventory sorts 33 endpoint operations into 8 tags, a tag being a named group of related operations, and gives every operation an HTTP method, a path, a summary and an operation ID.

Five of those operations fall under the Subscription tag: `getAllSubscriptions`, `getSubscriptionDetails`, `getSubscriptionVersions`, `getAllTrialSubscriptions` and `getTrialDetails`. Every one of the five is a GET request.

Two of them are list operations for a Zoom partner, and they split subscriptions by kind. Paid subscriptions come from `GET /commerce/subscriptions`, whose operation ID is `getAllSubscriptions`. Trial subscriptions come from a different path, `GET /commerce/trials`, whose operation ID is `getAllTrialSubscriptions`. With the Commerce base URL of `https://api.zoom.us/v2`, the two requests are written in full as follows.

```
GET https://api.zoom.us/v2/commerce/subscriptions
GET https://api.zoom.us/v2/commerce/trials
```

The name `getAllSubscriptions` can suggest that it covers every kind of subscription, but the summary that `commerce.md` gives it is narrower: "Gets paid subscriptions for a Zoom partner." The trial endpoint has its own summary, "Get trial subscriptions for a Zoom partner", so an integration that wants both paid and trial subscriptions has two endpoints to call.